Seven steps carry a dashboard request from description to finished file in the Data Analyst plugin from Anthropic's anthropics/knowledge-work-plugins repository. Claude first works out the requirements, then collects the data and designs a layout. Building the HTML follows, along with implementing the chart types and adding interactivity. The seventh step saves the file and opens it. This sequence is the workflow of the `/build-dashboard` skill.